Darnell builds a mobile game and keeps a remote link open to his Claude Code session. The link tried to re-establish itself, gave up, and left this line in the transcript:

```text
Remote Control disconnected — OAuth token refresh failed — run /login to re-authenticate
```

This Remote Control message means claude.ai rejected his saved login token while Claude Code was reconnecting, and refreshing the token produced no new one. Claude Code also reports `OAuth token refresh failed` when the login service stays unanswered until the connection's credential expires. His local session keeps running in either case.

He runs `/login` to sign in again, then `/remote-control` to reconnect the session. The second step is needed, because only messages ending `run /login to restore Remote Control` reconnect on their own.